# How to get Claude Code to notice more of your skills

On every turn, Claude Code shows Claude a listing of your skills and their descriptions. That listing has a cap, expressed as a share of the context window. Going over the cap does not remove any skill's name, but the least-used skills lose their descriptions. Claude can still invoke those skills; it is less likely to pick one on its own. If rarely used skills are being passed over, work through these steps.

**1. Measure the listing.** Run `/doctor`. It reports how much context the skill listing takes and which skills account for the most of it.

**2. Enlarge the budget, if you can spare the context.** `skillListingBudgetFraction` takes a number greater than `0` and at most `1`. Its default of `0.01` reserves 1% of the context window. Doubling it looks like this:

```json
{
  "skillListingBudgetFraction": 0.02
}
```

More descriptions stay visible, and each turn uses more context.

**3. Or shorten each entry.** `skillListingMaxDescChars` limits the characters shown from each skill's `description` and `when_to_use` text, and anything longer is cut at the limit. It is a positive integer with a default of `1536`. A lower number fits more skills inside the budget from step 2.

**4. Raise the per-skill limit when truncation is the problem.** If long descriptions are being cut off, increase the value and accept the extra context per turn:

```json
{
  "skillListingMaxDescChars": 2048
}
```

Both keys can go in any settings file: user (`~/.claude/settings.json`), project (`.claude/settings.json`), local (`.claude/settings.local.json`), or managed.